**The CRM we use has people log in through OAuth. Which credential type do I send to the Claude Tag API for that?**

None of them. Credentials added through the Claude Tag API (a beta, for Claude Enterprise organizations only) are meant for services that take an API key, a password or a private key. An OAuth sign-in is a different method, and so is a client secret. For either one, open claude.ai and add a connector to the Claude Tag Bundle, the object you attach to the Slack channels where Claude works.

The type named `oauth2_jwt_bearer` can mislead people here. It's for a private key used in the OAuth 2.0 JSON Web Token (JWT) bearer flow, which isn't the sign-in your CRM asks for.